An empty cell appears in the morning table, and a cost accountant asks whether he should type in a zero before copying the figures. Under the pulse day record contract of the claude-for-manufacturing plugin, in Anthropic's claude-plugins-official repository, that blank is deliberate. The record is the daily per-site row that `morning-plant-pulse` writes, and a metric that could not be computed is stored there as null.

A reader shows a null metric as a gap in the chart and a blank in the table. It labels the spot *not computed* and takes the reason from `gaps`, the list of missing, stale or partial inputs:

```yaml
gaps: ["downtime export did not land; availability, OEE and downtime not computed"]
```

The value is never displayed as 0 and never as 1.0. The contract states the rule as "Null is not 0, and a missing component is never 1.0."